Observability, as Anthropic's guide "Zero Trust for AI agents" uses the term, reveals what actually happened, whereas access controls prevent unauthorized actions. The guide holds that an organization lacking comprehensive logging and audit trails cannot verify that its access controls worked as intended, cannot investigate incidents and cannot demonstrate compliance. Effective observability, it says, "captures not just what agents did, but why they did it and who authorized it."